Enterprise Frontier Safeguards (EFS, in beta) calls for a new organization when a company has both a Business Associate Agreement (BAA) with Anthropic and Legacy Zero Data Retention (ZDR). Such a company must not confirm that its current Claude organization is free of protected health information (PHI). The prohibition holds in both places where the confirmation could be given: the Verification Portal, Anthropic's site for program applications, and the company's account team.